**Worked example: rewriting a manager's notes into a review**

A manager must review a direct report and has three rough notes: "Great job," "You're careless" and "Improve communication." Writing a review for a direct report and converting vague feedback into specific behavioral examples are both stated uses of the `performance-review` skill in the human-resources plugin of Anthropic's anthropics/knowledge-work-plugins repository. Its other stated uses are supplying a self-assessment template at the start of review season and prepping rating distributions and promotion cases for calibration.

The manager review template opens with an overall rating of Exceeds, Meets or Below Expectations and a 2-3 sentence Performance Summary. Key Strengths, Areas for Development, Goal Achievement, Impact and Contributions, a Development Plan and a Compensation Recommendation follow. Each note can be rewritten using the skill's own tips and examples.

*First note.* Key Strengths asks for a specific example with each strength, and the skill says "Great job" does not count as feedback. Its model of a specific statement is "You reduced deploy time 40% by implementing the new CI pipeline."

*Second note.* "You're careless" judges personality. The skill advises describing behavior instead, as in "Your documentation has been incomplete."

*Third note.* Areas for Development calls for specific, actionable guidance. The skill labels "Improve communication" vague and offers "Present at the next team all-hands" as an actionable version.

The finished review should contain both praise and constructive points, because the skill counts both as essential. It also says neither kind should come as a surprise.